For a theater's ticketing back end, a contractor wants Claude to inspect nightly export files from the command line. Her first draft labels the capability `terminal`, since that word reads well in her logs.

The bash tool on the Claude API does not accept a custom label. Its definition requires exactly two fields: `type`, which carries the version, and `name`, whose value has to be `bash`. Using the Python SDK, the request looks like this:

```python
client = anthropic.Anthropic()

response = client.messages.create(
    model="claude-opus-5-6",
    max_tokens=1024,
    tools=[{"type": "bash_20250124", "name": "bash"}],
    messages=[
        {"role": "user", "content": "Show the export files written last night."}
    ],
)
```

Because this is a client tool, Claude only names the command, and the ticketing application executes it.